The boolean `use_cache` decides whether Claude's web fetch tool may answer with cached content. Its default is `true`, and it requires `web_fetch_20260309` or later, a range that includes `web_fetch_20260318`. With `"use_cache": false`, the tool bypasses the cache and retrieves fresh content, at the price of higher latency. Reserve that value for cases where the user explicitly requests fresh content or the source changes rapidly. Microsoft Foundry deployments hosted on Azure support only `web_fetch_20250910` and therefore have no cache bypass.